Greta has two document search engines in LlamaIndex, one per company filing, and a keyword check that decides which one a question goes to. She would prefer that Claude make the choice.

The Claude Cookbook's LlamaIndex ReAct agent tutorial (March 2024) turns each query engine into an agent tool with `QueryEngineTool`, giving it a name and description through `ToolMetadata`. In Python:

```python
from llama_index.core.agent import ReActAgent
from llama_index.core.tools import QueryEngineTool, ToolMetadata

query_engine_tools = [
    QueryEngineTool(
        query_engine=lyft_engine,
        metadata=ToolMetadata(
            name="lyft_10k",
            description=(
                "Provides information about Lyft financials for year 2021. "
                "Use a detailed plain text question as input to the tool."
            ),
        ),
    ),
]
agent = ReActAgent.from_tools(query_engine_tools, llm=llm, verbose=True)
```

She adds a matching `uber_10k` entry for the second engine. `llm` is Claude Opus 5.5, and `from_tools` is the same call used for function tools.